A veterinary clinic's practice software has no integration options, so a developer has Claude click through its appointment screens. The Python code for Claude Opus 5 called `client.beta.messages.create` with the beta header `computer-use-2025-11-24` and declared a tool named `computer`, along with a screen width and height.

On Claude Opus 5.6, computer use (Claude operating a computer's screen) works only through the `computer_toolset_20260801` toolset, and earlier versions return a 400 error. The new request is shorter. On the Claude API it goes through plain `client.messages.create`, the old beta header is dropped, and the toolset entry carries neither a `name` nor display dimensions:

```python
client.messages.create(
    model="claude-opus-5-6",
    max_tokens=4096,
    tools=[{"type": "computer_toolset_20260801"}],
    messages=[{"role": "user", "content": "Open tomorrow's appointment list."}],
)
```

The clinic's agent loop needs updating too, because the toolset reports actions differently from `computer_20251124`.